Haruka looks after internal tools for an online retailer whose Datadog account isn't on a US site. She wants Claude to pull logs and metrics when her team debugs checkout errors in a channel, and she wonders whether her site is supported at all.

Claude Tag's Datadog connector has three entries for sites outside the US:

- **Datadog (EU)**: EU, `api.datadoghq.eu`
- **Datadog (AP1)**: AP1, `api.ap1.datadoghq.com`
- **Datadog (AP2)**: AP2, `api.ap2.datadoghq.com`

Her account is on AP1, so she opens **Organization settings > Claude Tag > Claude's connectors**, clicks **Add**, and selects **Datadog (AP1)**. Choosing AP2 or the plain **Datadog** entry, which is US1, wouldn't work, because Datadog has a separate API host per site and a key only works against its own.